**Keeping an eye on a CI job while you keep talking to Claude**

You might want to hear when a CI job or PR changes status while the conversation in Claude Code carries on. The same need comes up with errors appearing in a log file, files changing in a directory, output from a long-running script, or messages arriving on a WebSocket feed. Ask Claude to watch any of these, and it observes in the background and reacts to changes. The tool behind this is Monitor.